"After each tool result, reflect on what it shows and plan your next step before you act." Anthropic's inventory agent tutorial gives this one-sentence instruction to `claude-opus-5-6`, so that the agent is asked to weigh a stock or supplier record before its next move in the tool loop. The Python code keeps the sentence in a constant named `SYSTEM` and includes it in every Claude API request as `system=SYSTEM`, which makes it the system prompt.